The TTL (time to live, or lifetime) of a Claude API prompt cache entry defaults to 5 minutes, and it is renewed through use: whenever the cached content is used, the cache is refreshed at no additional cost. For workloads where 5 minutes is too short, prompt caching offers a 1-hour cache duration, which comes at additional cost.